**Q: I only use Claude Code, not the desktop app. Am I right that Anthropic's productivity plugin is Cowork-only?**

No, it runs in both. The productivity plugin, which lives in Anthropic's knowledge-work-plugins repository on GitHub, is primarily designed for Cowork, Anthropic's agentic desktop application, but its README states that it also works in Claude Code.

The plugin provides three things: task management, workplace memory and a visual dashboard. The README describes the aim this way: "Claude learns your people, projects, and terminology so it can act like a colleague, not a chatbot." Cowork is the main target of the design, and Claude Code is a supported second home.